More than 256M characters of stream-json input arriving without a single newline causes Claude Code to fail. A program that feeds stream-json to the CLI and never writes a line break hits this limit once its output passes that length. The command-line error that Claude Code prints in this case is `Error: stream-json input carried over 256M characters with no newline`.